**Code blocks and prompts that keep the app's look**

Code blocks, permission prompts, the prompt box, and the questions that Claude asks in a dialog look the same in the Claude Desktop app's Code tab after a Claude Code mod styles the messages. This is expected behavior. None of these parts has a key in the `style` object of `$.theme.set` (Claude Code v2.1.329 or later), which covers message words, headings, your messages, Claude's reply text blocks, and tool call rows through `Text`, `Heading`, `UserMessage`, `AssistantMessage`, and `ToolUse`.